Handed a karaoke app's song-request interpreter, which runs on Claude, a contractor is told the eval command and nothing about what it writes. He starts guessing at field names for a script to summarize failures.

No guessing is needed. In the `/claude-api hillclimb` flow, the iterative loop for improving an app against a fixed eval, the opening step offers two ways to learn the output shape. One is to run the eval once, which also confirms that it works. The other is to work from a recent results file, if one is handy.

With real output in front of him, the contractor can see whether each case carries the full transcript, `model`, `usage` and grade dict that the flow requires. If a teammate ran the eval yesterday, that file will do; otherwise he launches the command.